**Is `invalid-beta-name` an error code that I can match on?**
*A sample Claude API error contains `invalid-beta-name` in backticks, and I was about to hard-code that string in my handler.*

Don't, because it isn't a code. When the Claude API rejects a value in the `anthropic-beta` header, which carries the names of experimental features, the message repeats the offending name in backticks. In the sample, the caller had literally sent `invalid-beta-name`:

```text
Unexpected value(s) `invalid-beta-name` for the `anthropic-beta` header.
```

Your own failure will show whichever name the API refused, either because it's invalid or because your organization lacks access to it. Read the quoted text to learn which beta to fix. For handler logic, the response's HTTP status is `400` and its error type is `invalid_request_error`.